The clinical-trial-protocol skill in Anthropic's anthropics/healthcare repository includes blinding and duration among the choices Claude must justify in a protocol's design rationale. Blinding is treated as a way to minimize bias when endpoints are subjective, and an open-label design can be acceptable when endpoints are objective. Study duration is based on three things: the expected time to effect, the natural history of the disease, and similar trials.